**Complete listing with commentary: a thinking inventory agent in the Claude Python SDK**

The program below answers a stock question with `claude-opus-5-6`. Imports are left out, and the records are made up.

```python
client = anthropic.Anthropic()

RECORDS = {
    "MUG-9": "stock: 300, weekly sales: 30, supplier: SUP-2",
    "SUP-2": "lead time: 4 weeks, minimum order: 200 units",
}

get_record: ToolParam = {
    "name": "get_record",
    "description": "Get a product or supplier record by ID.",
    "input_schema": {
        "type": "object",
        "properties": {"id": {"type": "string"}},
        "required": ["id"],
    },
}

SYSTEM = (
    "After each tool result, reflect on what it shows and "
    "plan your next step before you act."
)

messages = [{"role": "user", "content": "Does MUG-9 need a reorder yet?"}]

while True:
    response = client.messages.create(
        model="claude-opus-5-6",
        max_tokens=16000,
        thinking={"type": "adaptive", "display": "summarized"},
        system=SYSTEM,
        tools=[get_record],
        messages=messages,
    )
    for block in response.content:
        match block.type:
            case "thinking" if block.thinking:
                print(f"[thinking] {block.thinking}")
            case "tool_use":
                print(f"[tool_use] {block.input['id']}")
            case "text":
                print(f"[text] {block.text}")
    messages.append({"role": "assistant", "content": response.content})
    if response.stop_reason != "tool_use":
        break
    results = [
        {
            "type": "tool_result",
            "tool_use_id": block.id,
            "content": RECORDS.get(str(block.input["id"]), "Not found"),
        }
        for block in response.content
        if block.type == "tool_use"
    ]
    messages.append({"role": "user", "content": results})
```

*The tool.* `get_record` is a `ToolParam` dict made of a `name`, a `description` and an `input_schema` that requires a string `id`. The API learns about it through `tools`.

*The request.* One `client.messages.create` call carries both the adaptive thinking configuration and the tool list, with `max_tokens` at 16000.

*The printing.* Each block type keeps its content in a different attribute: `thinking`, `input` or `text`. Thinking is printed only when the string is non-empty.

*The loop.* The response content joins the history as an assistant message first, untouched, because edited or rebuilt thinking blocks cause a 400 error. The exit test follows. If the stop reason is `"tool_use"`, the program answers every tool call and groups the `tool_result` blocks into a single user message, then sends the next request.